Yesterday Kenji went through his diabetes labs with Claude. Today he opens a new chat to plan a camping trip and is curious whether his test values will resurface, and what becomes of yesterday's conversation.

He was using the HealthEx connector, which links personal health records to Claude for Pro, Max, and Ultra users in the United States. Two rules answer his questions. First, chats that use the HealthEx integration are never used to train Anthropic's models. Second, Claude's memory feature is designed so that Claude does not use sensitive health data in future conversations, while still keeping his areas of concern in mind to inform those conversations.

For a fresh look at specific results, Kenji can ask a health question with HealthEx connected, and Claude pulls the data needed for that question.